**After a compaction in my Go agent, Claude seemed to lose a tool I had added mid-run through the Anthropic SDK's tool runner. What could have happened?**

One rare case fits. A compaction response, the summary that replaces earlier messages, can come back without `tool_changes` even though the summarized messages added or removed tools. The model then goes back to the tools listed in `Params.Tools`, and the Go tool runner does not detect it.

If you need the change restored, call `AddTools` or `RemoveTools` again after that compaction:

```go
runner.AddTools(dbQueryTool)
```

The same case can undo a removal on the model's side, since the model returns to `Params.Tools` either way. Both methods need the `inline-tools-2026-09-15` beta, which you pass in `Betas` yourself.